Priya looks after Slack tooling at a logistics firm. She notices that the dispatch channel uses a different model from the one she expected, and she wants to know where that choice was made.

The Anthropic Terraform provider (public beta, so breaking changes may come) can tell her. Its `anthropic_beta_claude_tag_slack_channels` data source lists Claude Tag's Slack channels, and each item has a read-only object, `items.sources.model`, naming the settings level that the channel's `model` value comes from. It has six nested attributes: `default`, `slack_channel`, `slack_default`, `slack_grid_channel`, `slack_parent_channel` and `slack_workspace`.

She sets `include_inherited` to `true`, so that `settings` holds what applies once higher levels are counted and every member of `sources` names its level.

```hcl
data "anthropic_beta_claude_tag_slack_channels" "dispatch" {
  slack_workspace_id = "T0123ABCD"
  slack_channel_id   = "C0456EFGH"
  include_inherited  = true
}

output "model_source" {
  value = data.anthropic_beta_claude_tag_slack_channels.dispatch.items[*].sources.model
}
```